**Q: Rough quarter for one of my households, and we lagged the benchmark. Is the prep doc going to tuck that near the bottom so I can lead with something nicer?**

No. The `/pre-meeting` skill in Anthropic's Claude for Financial Advisors plugin tells Claude to do the opposite. If the portfolio trailed its benchmark, the underperformance goes first in the Portfolio Review tables and at the top of Talking Points, with an honest explanation rather than buried. The skill's stated reasoning is that "advisors lose trust by dodging it." The Talking Points & Anticipated Questions section also covers likely client questions, especially about underperformance or markets, with suggested framing for the advisor.